Three things are left on a Docker Compose host when a beta MCP tunnel in Claude Enterprise is replaced: the running install, a scheduled renewal job, and credentials. The install is stopped with `docker compose down`, run inside the old install's directory. The renewal job has to be removed from the host's schedule as a separate action. The credentials wait until the old tunnel is archived, and deleting them means deleting the old install's `data/` directory using its full path.